**Waiting for a slow tool doesn't clear the way to summarize**

An agent starts a long data export through an async tool, waits until the export completes, and then asks Claude to summarize the conversation. The request still comes back as a 400 if the history holds the earlier in-progress result. On-demand compaction (Claude API beta, `compact-2026-09-04`) rejects a request that sets `compaction` whenever that block remains in `messages`, whether or not the tool is done. Before compacting, check the history for a `tool_result` block marked `status: "running"`.